# Five misconceptions about server-side fallback

Each claim below is false. All concern server-side fallback, the beta (`server-side-fallback-2026-07-01`) on the Claude API and on Claude Models on Google Cloud (Anthropic managed) that retries a refused request on a model chosen through the `fallbacks` field.

**"It protects against capacity problems."** A rate limit or overload error never starts a fallback. The only trigger is a safety classifier's refusal, so your client still has to retry those errors.

**"If the fallback model answered, the first model must have refused."** Sticky routing can send a turn directly to the fallback model. Nothing was declined on that turn, so no `fallback` block appears. Look for the `fallback_message` entry to spot it.

**"An unsupported effort value will raise an error."** When the fallback model doesn't support an effort or thinking value, it uses its own default and the API reports nothing. If an answer ignored your setting, put the field on that model's `fallbacks` entry.

**"Every listed model gets its chance."** On a message thread, the API might skip a fallback model. Sending the full conversation without a thread lets the request fall back to the skipped model. Some requests with a schema, meaning structured outputs or strict tool use, get no fallback at all.

**"Any Claude model can have a fallback list."** Claude Haiku 5.5 has no fallback models. Listing some for it returns this 400 error:

```text
'{model}' does not support the `fallbacks` parameter.
```

Delete `fallbacks` from those requests and retry refusals in your client.